**Q: We've had a workspace under `anthropic_workspace` for a while and now want it under `anthropic_beta_workspace`. How do we switch it over in the Anthropic Terraform provider without destroying it?**

Release the workspace from its old address and import it at the new one. On Terraform 1.7 and later, add a `removed` block with `lifecycle { destroy = false }` for the old `anthropic_workspace` address, and add an `import` block for the new `anthropic_beta_workspace` address. Before Terraform 1.7, do the same from the command line: run `terraform state rm` on the old address and `terraform import` on the new one. Both types refer to the same workspace. Editing only the type in the `resource` block doesn't move it, so use one of these two procedures.